**Which Anthropic PHP SDK version covers web fetch, code execution or cache diagnostics**

Web fetching with the 20260318 tool gained Anthropic PHP SDK support on 2026-06-29, in version 0.32.0. For code execution, the release of 2026-06-18 (0.30.0) added the tool named `code_execution_20260120`. Streaming events of type `system.message` were handled from 2026-06-24, in 0.31.0. Diagnostics for the cache arrived as a beta on 2026-05-13 with 0.22.0. Back on 2026-04-16, version 0.16.0 had introduced `user_profiles` and token budgets.